Pasting the line that Claude Code shows on exit cannot execute anything contained in a session's name, because version 2.1.299 of October 14, 2026 switched that resume command to the session ID. Narrow terminals got attention too: when the long flags are too wide, a worktree session's resume command falls back to the short `-w` and `-r`, and for a kept worktree where even those do not fit, the rows above give the place to run it.